When a harness summarizes older turns and keeps recent ones verbatim, the Claude API's preserved-thinking prefix check finds that the history ahead of the retained `thinking` blocks has changed. Matching on one pattern word in the diagnosis header will not catch every case, because the word varies with the amount removed. One conversation may show `compaction_summary`, another `tail_kept`, and a third `unknown` with `kind=blocks_replaced`, all from identical code. Recognize the cause by checking whether the kind is `blocks_replaced` or `blocks_removed` and by reading what the attribution lines of `prefix_diff.py`, the migration diff script, say about the affected messages.